**Refreshing a connector's description, categories, or icon**

To swap an outdated icon, rewrite a description, or adjust categories for a connector already published in the Claude directory, the developer changes the listing rather than the MCP server behind it. Certain changes of this kind are editable directly, and others have to go through review. All of them are listing details, handled in the developer portal at claude.ai/directory/manage.